**I've seen plenty of agent demos that only show the happy path. Does the issue-to-PR mock in claude-cookbooks make the agent recover from anything?**

It does, in two planted places. The mock workflow used by the Claude Managed Agents cookbook `CMA_orchestrate_issue_to_pr.py` has two recovery points built in. The first comes at CI: an incomplete first fix fails with a pytest traceback. The second comes at review: the mock reviewer-bot blocks the merge if the `slugify()` function, the one containing the bug, is missing a docstring. Each one triggers on a condition, an incomplete fix in one case and an absent docstring in the other. The files for this workflow live in `managed_agents/example_data/orchestrate` in the anthropics/claude-cookbooks repository.